Every agent demo that Marcus found online was tangled up with someone else's business problem: stock picking, trip planning, code review. He builds logistics software and only wanted to see how agents pass notes to each other, without picking that logic out of hundreds of unrelated lines.

The Claude Cookbook's "Async multi-agent orchestration" recipe, written for the Anthropic Python SDK and asyncio, suits him because it has no domain task at all. It contains only the messaging and subagent mechanics. Each tool call and each inbox delivery is printed live, and a summary trace of tool counts per agent prints at the end, so Marcus sees exactly which tools fire and in what order. Once the sequence makes sense, he drops in his own tools, such as a shipment lookup, and his own task, and keeps the messaging skeleton.